An engineer at a logistics firm wants to set up a conversation as soon as a dispatcher opens the help panel, with the model and system prompt already chosen. Many dispatchers close the panel without typing, and he wonders whether setup alone would make a call to the API.

In the Anthropic Go SDK, `client.Beta.Messages.NewThread(...)` creates a message thread, a beta feature that keeps the conversation on the server. The constructor takes what `New` takes and sends nothing until the first turn. He can build the thread when the panel opens, and the first request goes out only when he calls `thread.Send`.

```go
thread := client.Beta.Messages.NewThread(anthropic.BetaMessageThreadCreateParams{
	Model:     anthropic.ModelClaudeSonnet5_6,
	MaxTokens: 1024,
	System:    []anthropic.BetaTextBlockParam{{Text: "You are a concise assistant."}},
})
```